Tenants of a co-working building all reach the internet through one proxy. A startup there makes a contract-drafting tool on the Claude API and plans to trust the proxy's address, reasoning that a stolen key would then be useless outside its own desks.

IP allowlisting (in beta) does make a leaked API key much harder to use, because covered requests from unlisted public addresses are denied. A shared proxy weakens that. The check looks at the request's public IP address, and other people who use the proxy leave through the same one. An attacker holding a leaked key, or a stolen sign-in, could potentially use it through that proxy.

The startup can add the address, but should know the risk. The allowlist limits where a key works, not how long, so a short key expiration or Workload Identity Federation's short-lived tokens is safer than allowlisting alone.